School timetables generated through the Claude API come back as JSON, and the developer testing a cheaper configuration intends to have a second model call score each one. That model-graded judge is itself API spend that needs approval, so it is acceptable only when nothing cheaper exists.

Three kinds of judgment come first: golden answers to diff each output against, a short rubric that a person scores, or an automated checker, such as tests passing, JSON validating, or required fields being present. The rule is to pick whichever is cheapest for the workload.

For the timetables, a checker fits. A script can confirm that the JSON validates and that the required fields, such as room, teacher and period, appear in every entry. That produces a pass rate for the cost eval without paying for a judge.